aia-generation is the skill in the AI Governance Legal plugin, from the Claude marketplace, that runs an AI impact assessment (AIA). The assessment has five parts: structured intake, risk analysis, regulatory classification for each regime in scope, a policy consistency diff, and a recommendation with conditions. Classification is done per regime in scope, and the recommendation carries conditions.